Two practical questions come up when a company offers Enterprise Frontier Safeguards (EFS) to its customers on Amazon Bedrock: where to configure the place that holds retained Claude prompts and responses, and how reports of possible misuse reach the team. The Claude Platform pages answer both, but their answers don't carry over to Bedrock. The configuration is done through AWS, with the bucket and key saved per project rather than on the account. The reports, called Safety Cases, arrive only as files.